Dividing character counts by four is how a ski resort's developer has been guessing the size of the instructions and trail-guide files behind a guest concierge bot. She now has to estimate what the bot will cost before launch, and she does not want to generate replies just to learn how big the inputs are.

The Claude API's `count_tokens` fits this job. It returns the token count of prompts and files without running inference, meaning the model produces no answer. She can measure the system prompt and each guide file with it, then price the counts with per-model rates from Anthropic's current Pricing page.

The result is still an estimate. A single-turn measurement misses the history that builds up over a multi-turn chat, so she should compare her figure with the monthly bill once one exists.